A finance transformation manager must report whether the firm's Claude trial is working, and he fears he will end up with nothing but anecdotes. Phase 2 (Pilot) of Anthropic's Claude adoption roadmap for financial firms addresses this. In that phase the champions, the chosen pilot teams, run real workflows with real data and measure success against criteria defined upfront.

Anthropic names two criteria. The first, a common one, is time saved, tracked as the team's cycle time on the pilot job before and after Claude. The second is how often a user keeps Claude's draft without a meaningful rewrite. Together, Anthropic says, the two help a firm assess whether the pilot is working. Before the trial starts, he records how long the chosen job takes today and agrees with the teams to log which drafts were kept and which were substantially rewritten.